**Production on Claude Fable 5.2 is throwing prefix check 400s, and the real fix is two days out. Is there a way to keep serving users until then?**

Yes. Set `prefix_mismatch_behavior` to `"drop_block"` and send the `thinking-binding-controls-2026-08-01` beta header. A prefix mismatch occurs when the `system` prompt, `tools` or messages ahead of a `thinking` block have changed. With `"drop_block"`, the API discards the affected blocks and the request continues without that reasoning.

Keep it only while you fix the edit that causes the mismatch, since dropping blocks can raise output tokens. Afterward, go back to the default, `"error"`, which is the setting to run in production if a mismatch can only mean a bug in your code.